Faster workflows with Claude were reported by 98% of users in a 13-team pilot at a humanitarian organization whose work spans more than 200 programs in 35+ countries. That organization is Prosper Global. The figure appears in Anthropic's "Claude for Nonprofits" Q&A titled "Prosper Global on what AI makes possible in humanitarian work," which discusses the pilot and what changes when field teams hold the tools themselves.